**I set `mcp-tunnels-2026-06-22` on my Messages request. Is that the beta it needs?**
*The name says tunnels, so I grabbed it.*

That beta belongs to the Tunnels API. A Messages API request that reaches Model Context Protocol (MCP) servers through an MCP tunnel on Claude Platform (research preview) needs one of three MCP connector betas: `mcp-client-2026-11-21`, `mcp-client-2026-09-15`, or `mcp-client-2025-11-20`. Any single one satisfies the requirement. In the Python SDK, pass it in `betas`:

```python
client = anthropic.Anthropic()

response = client.beta.messages.create(
    model="claude-opus-5-6",
    max_tokens=1000,
    messages=[{"role": "user", "content": "Use the hello tool to greet tunnel."}],
    mcp_servers=[
        {
            "type": "url",
            "url": "https://echo.YOUR_TUNNEL_DOMAIN_HERE/mcp",
            "name": "echo",
        }
    ],
    tools=[{"type": "mcp_toolset", "mcp_server_name": "echo"}],
    betas=["mcp-client-2025-11-20"],
)
```

Send the request in the workspace where the tunnel was created.